**Flashcards: details of programmatic tool calling that are easy to mix up**

Programmatic tool calling is the Claude Platform feature in which Claude writes code that calls your tools inside a code execution container. Cover each back, answer, then check.

**Front:** Oldest Claude Opus version listed for the feature?
**Back:** Claude Opus 4.5, on each of the four supported platforms.

**Front:** Lowest listed Sonnet and Haiku versions?
**Back:** Claude Sonnet 4.6 and Claude Haiku 5.5. These also hold on all four platforms.

**Front:** Which model is listed for the feature on the Claude API alone?
**Back:** Claude Mythos Preview. Claude Models on Google Cloud (Anthropic managed), Microsoft Foundry (hosted on Anthropic) and Claude Platform on AWS all omit it.

**Front:** Which Google Cloud offering is listed for the feature?
**Back:** Claude Models on Google Cloud (Anthropic managed).

**Front:** Which Microsoft Foundry offering?
**Back:** The one hosted on Anthropic.

**Front:** How do the model lists of those two offerings differ?
**Back:** They don't differ. Their Messages API model support for programmatic tool calling is identical, and it matches the Claude API list except for Claude Mythos Preview.

**Front:** Is the feature eligible for HIPAA?
**Back:** No, its HIPAA status is "not eligible."

**Front:** Is it eligible for zero data retention (ZDR)?
**Back:** No, it is not eligible for ZDR either.

**Front:** Which requests do those two data handling statuses cover?
**Back:** Requests to `/v1/messages` that use the `code_execution` tool.